The Claude Console is where an eligible organization can set up HIPAA readiness for the Claude API. From the Console directly, it can review the Business Associate Agreement (BAA), execute it, and enable HIPAA readiness, the arrangement for processing protected health information (PHI) with supported API features. The Console's role ends at setup: processing PHI through the Console interface is not covered by HIPAA readiness.